**Q: I heard a TRES Finance rollup rule can still be edited while it's pending. Is that true?**

Yes, with a caveat. A rollup rule consolidates repetitive sub-transactions into one entry per day or month, and TRES Finance supports editing an existing rule in PENDING status by passing a top-level `ruleId: <id>`. The risk is timing: pending rules may be auto-approved after a delay, so an in-place edit can race with the rule's activation.

For that reason, the tres-rollup-rules skill in the TRES Finance plugin for Claude Code tells Claude to prefer creating new rules. Claude is to edit a pending rule only when the user explicitly asks for that.